**Semantic navigation in Claude for Word**

Semantic navigation is a feature of Claude for Word, the Microsoft Word add-in for Pro, Max, Team, and Enterprise plans. It finds every provision or passage in the document that touches a specific theme, as in "Find every provision touching data retention." Claude returns thematic matches, not just keyword hits, and clicking a result navigates to the relevant location in the document.